**`strictKnownMarketplaces` and `blockedMarketplaces` in Claude Code**

These two managed settings control which marketplace sources Claude Code plugins may come from: `strictKnownMarketplaces` is the allowlist and `blockedMarketplaces` is the blocklist. A marketplace is a catalog of plugins, and its source is the git repository, URL, or local path that Claude Code fetches it from. Matching happens against that marketplace source. The entry an individual plugin has inside the marketplace plays no part in the match. An allowlist entry for a GitHub-hosted marketplace looks like this:

```json
{
  "strictKnownMarketplaces": [
    { "source": "github", "repo": "your-org/approved-plugins" }
  ]
}
```